An async tool flow on the Claude Messages API typically takes three requests. Take a coding agent whose `run_tests` tool needs 4 minutes:

1. The application sends the user's task, and Claude calls `run_tests`.
2. Right away, the application adds a result for `run_tests` with `status: "running"`. Claude says that the tests are running and then calls `wait`, the tool it uses when nothing remains but to await a result.
3. When the tests finish, the application adds a result for `wait` and a second result for `run_tests` that has the outcome. Claude reports which test failed.